A content director at a marketing firm wants to add writing guidance for Claude in one Slack workspace. She fears it will replace the company-wide guidance already set as an organization default.

It will not, because the Claude Tag `instructions` setting adds up. The text of every settings level that sets it (for example, the organization's Slack defaults and the workspace) is joined, broadest first. This differs from settings such as `enabled` and `model`, where the nearest level that sets a value decides.

An engineer on her team can check the outcome with the `anthropic_beta_claude_tag_slack_workspaces` data source in the Anthropic Terraform provider (public beta). With `include_inherited = true`, `settings` holds what applies in the workspace. The `instructions` list under `sources` names every level that contributes text, broadest first, in the order the text is joined, and is empty when none does.